**Planning form A/B tests for more qualified leads**

Getting more qualified leads from a website form is the goal that one Claude marketplace plugin attaches to its planning of A/B tests, meaning comparisons between two versions. Alongside test planning, its listing says that it can lay out a form as a multi-step flow, make the form more accessible on mobile, and produce a responsive preview in HTML. The plugin is Form Design & Copy from Automations.app.